`beta:agents:versions` is the resource in Anthropic's `ant` CLI for the versions of a Claude Managed Agents agent (beta). Its `list` command takes the agent through `--agent-id`. Adding `--transform '{version,created_at}'` trims each record to those two fields, and `--format jsonl` prints one JSON object per line. Below, `FIRST` is filled with an agent ID and then passed along:

```sh
FIRST=$(ant beta:agents list --transform id -r --max-items 1)
ant beta:agents:versions list --agent-id "$FIRST" --transform '{version,created_at}' --format jsonl
```